**Review notes on a draft rollout plan for unified Claude (Team plan)**

The draft covers the new unified Claude experience, in which chat and Cowork share one conversation. An Owner or Primary Owner enables it with the Chat and Cowork unified setting. Three statements need correcting.

**Draft: "Any Team organization can enable the setting."**
Add the exception for zero data retention (ZDR). The unified experience isn't available yet where ZDR is in use, and owners of those organizations have no way to turn on Chat and Cowork unified. Such organizations keep using chat and Cowork as they do today. For other organizations, the draft should also list the prerequisite that Cloud code execution and file creation is on, since longer tasks run remotely.

**Draft: "Members will be told to use Efficient mode."**
Remove this line. Team plans don't have Efficient mode, so members can't follow the instruction.

**Draft: "If we roll back, the trial period's usage will return to the Chat and Cowork lines."**
Only new usage returns. After an owner turns the unified experience off, fresh activity is reported under Chat and Cowork again, while usage from the period when it was on stays labeled Chat and Cowork unified. Reports that span the trial will keep showing that line after a rollback. The rollback option is also temporary: on February 1, 2027, the separate chat and Cowork experience ends and organizations without ZDR move to unified Claude.